**Q: Plugin finished. How do I publish it for other Claude Code users?**

Publishing a Claude Code plugin has three parts: give it a version, put it in a marketplace, and submit it for review.

The manifest, the `plugin.json` file inside the plugin's `.claude-plugin/` folder, can carry a `version` field:

```json
{
  "name": "my-plugin",
  "description": "Migrated from standalone configuration",
  "version": "1.0.0"
}
```

You don't need to publish just to try the plugin yourself. Running `claude --plugin-dir ./my-plugin` loads it for a single session without installing it and without any marketplace. Once you want versioned releases, move on to the publishing steps: set the version, add the plugin to a marketplace, and send it in for review.